**Why a customer's own EFS bucket might stay empty**

Data might never arrive in an end customer's bucket, or their Messages API requests might fail, when the traffic leaves from an unsuitable Google Cloud project. Under Enterprise Frontier Safeguards (EFS, beta), a project is unsuitable if it has an EFS bucket set or if another organization uses it for EFS. That rules out the project where the platform saved its bucket. For a customer who holds their own key and bucket, the platform asks its Anthropic account team to set up the sending projects.